Each entry in `phases` has an `id`, a `name` and a `description`. The field arrives on `workflow_run.created`, the Claude Managed Agents (beta) event for a new dynamic workflow run, and it lists the phases that the workflow declares. The list can be empty. Today it contains all of a run's phases, but the API doesn't promise that, so a client should accept a started phase that is missing from the list and listed phases that never start.